`allowWrite: ["/"]` in Anthropic Sandbox Runtime (srt) on Linux extends pins, the mountpoints that stop ancestors of protected paths from being renamed or removed, to every ancestor, including other allowed write roots. With `allowWrite: ["/", "/work"]` and a protected path inside `/work`, `mv /work /work.bak` fails with `EBUSY`. The pins stop below the top-level directory, which is bound writable over them and becomes the one new filesystem boundary. Moving or linking between `/tmp` and `/home`, for instance, hits `EXDEV`; `mv` falls back to copying, but `ln` and a raw `rename(2)` do not.